**Getting both consistency and thorough reasoning from Claude**

Two goals often arise in the same task: results that stay consistent, and assurance that Claude weighed every important factor before concluding. One prompt can serve both by carrying two kinds of instruction. A list governing format and content, known as output quality guidelines, is paired with a sequence for thinking the problem through first, known as process steps. Claude Academy's Building with the Claude API course notes that this pairing is common in professional prompting.